Sofia, a mobile developer, has a script in her Claude Code plugin that only matters when a file is being written. It currently loads its configuration on every run, even when it ends up doing nothing, and she wants to skip that work.

Lazy loading, as the plugin-settings parsing guide of the plugin-dev toolkit (anthropics/claude-plugins-official) describes it, means parsing settings only when they are needed. The script reads its stdin with `input=$(cat)` and runs quick checks that need no file I/O. It takes `tool_name` from the input with `jq` and exits with status 0 if the tool is not `Write`. Only after that does it look for and parse `.claude/my-plugin.local.md`.

```bash
#!/bin/bash
input=$(cat)

tool_name=$(echo "$input" | jq -r '.tool_name')
if [[ "$tool_name" != "Write" ]]; then
  exit 0  # Not a write operation, skip
fi

if [[ -f ".claude/my-plugin.local.md" ]]; then
  # Parse settings
  # ...
fi
```